**Q: I expected all of the Claude add-in's counters to flow to our own OTEL collector. Where do I find the Word document-edit counts?**

They aren't sent there. A custom OpenTelemetry collector for Claude for M365 (available to Claude Enterprise organizations and to direct-provider deployments on Amazon Bedrock, Vertex AI, Microsoft Foundry, or an LLM gateway) receives one counter: `office_agent.token.usage`, which appears as a span event on each `agent.stream` span whose model call completes.

The add-in's other counters, such as the Excel cell-edit collision count and the Word document-edit counts, are not sent to custom collectors and do not appear on spans. For a record of what Claude did to a document, use the `agent.tool_execution` spans, which describe tool calls.